A shell script that drives Claude Managed Agents needs the new session's ID for every later step, such as sending events or listing them. The `ant` CLI can open the session and hand back only that ID in one line, because `--transform` extracts a field from the response with a GJSON path and no `jq` is required. Given an agent ID in `AGENT_ID` and an environment ID in `ENV_ID`, the command for this is `ant beta:sessions create`:

```sh
SID=$(ant beta:sessions create \
  --agent "$AGENT_ID" \
  --environment-id "$ENV_ID" \
  --title "Task" \
  --transform id -r)
```